**The late event finally landed in our SIEM. What happens to the stand-in record our Compliance API Security posture check made for it?**

Compare the times first. A row 10 placeholder, which the daily check stores when the endpoint shows an attestation whose Activity Feed activity is missing, is replaced by an arriving activity whose `created_at` equals the placeholder's `attested_at`. Compare them as times, not as strings.

The other ending needs no activity: when two runs in a row do not show the attestation, resolve the placeholder. Runs that did not read the organization, or that show `not_evaluated`, neither count toward those two nor restart them. Should the attestation show again, reopen that same placeholder.